`FOLLOW_UP_REVIEW_SCHEMA` is the JSON schema for resumed reviews in the Claude Cookbook scheduled repository reviewer, a Python Claude Agent SDK recipe published August 26, 2026. It merges `FIRST_REVIEW_SCHEMA` (which requires `review_id`, `verdict` and `findings`) with three more required properties: `previous_review_id`, `previous_finding_ids` and `resolved`. Merging keeps the shared half in one place, so the two schemas can't drift apart.

```python
CONTINUITY_PROPERTIES = {
    "previous_review_id": {"type": "string"},
    "previous_finding_ids": {"type": "array", "items": {"type": "string"}},
    "resolved": {"type": "array", "items": {"type": "string"}},
}
FOLLOW_UP_REVIEW_SCHEMA = FIRST_REVIEW_SCHEMA | {
    "properties": FIRST_REVIEW_SCHEMA["properties"] | CONTINUITY_PROPERTIES,
    "required": [*FIRST_REVIEW_SCHEMA["required"], *CONTINUITY_PROPERTIES.keys()],
}
```